A developer handed a diff that adds or fixes Claude API prompt caching should be able to measure its effect on their own. The way to allow that is to include a script they can run before applying the change and again afterwards, comparing figures such as `cache_read_input_tokens` across the runs. The script to include is the cache probe, which repeats one representative request and reports usage.